**Briefing: The hook-development Skill and Its Stop Hook Example**

The hook-development skill, version 0.1.0, belongs to the plugin-dev toolkit in the GitHub repository anthropics/claude-plugins-official. It guides the creation and implementation of Claude Code plugin hooks, which are scripts that run on Claude Code events, and it concentrates on the advanced prompt-based hooks API.

Its description says it should be used when someone asks to create a hook, add a PreToolUse, PostToolUse or Stop hook, validate tool use, implement prompt-based hooks, use ${CLAUDE_PLUGIN_ROOT}, set up event-driven automation or block dangerous commands. A mention of any of these hook events also qualifies: PreToolUse, PostToolUse, Stop, SubagentStop, SessionStart, SessionEnd, UserPromptSubmit, PreCompact or Notification.

The skill's Stop example shows the layout shared by its configurations:

```json
{
  "Stop": [
    {
      "matcher": "*",
      "hooks": [
        {
          "type": "prompt",
          "prompt": "Verify task completion: tests run, build succeeded, questions answered. Return 'approve' to stop or 'block' with reason to continue."
        }
      ]
    }
  ]
}
```

The event name holds an array of entries, and each entry pairs a `matcher` with a `hooks` array. The matcher here is "*", while other examples use "Write", "Write|Edit" or "Edit". Objects in the `hooks` array have `"type": "prompt"` or `"type": "command"`.

A Stop hook executes when the main agent considers stopping, and its job is to validate completeness. Its decision output has three fields: `decision`, which is "approve" or "block", `reason`, and `systemMessage`.